# The agent map in `/review-commerce-agent`

Before comparing anything, the `/review-commerce-agent` command of the commerce-builder Claude Code plugin (anthropics/commerce-agents) describes the user's shopping or merchant agent in ten rows. Each row gets one line, backed by a file and line number, and the finished map is presented in chat before the command proceeds. The code being described is the path the user supplied or, failing that, whatever builds the model request.

The rows are:

- **Loop**: who owns a conversation, whether one model, a router in front, or a hand-off.
- **Rules**: where each rule lives, such as system text, a per-request template, a retrieved document or a tool description.
- **Tools**: the list, and whether any places an order, charges or applies a change.
- **Request**: what varies within a conversation, where the cache marks are, and what turn two's usage reports.
- **Content**: what text reaches the model and what is done to it first.
- **Writes**, **Figures**, **UI**, **Sessions** and **Evals**.

Comparison is deferred to Step 3, where the yardstick is the commerce-agents reference: the current repo if `shopping-agent/core/shopping_agent/backend.py` is present, otherwise a clone. That step yields a conversion table with one line per map row, and a row that already matches says so.

The first two rows show how a finding meets a pattern. Where the Loop row finds a router or one agent per domain, the reference uses one model per conversation and expresses procedures as skills (`stream_turn` in the role's `orchestrator.py`, `SkillRegistry` in `commerce_common/skills.py`; the role is shopping or merchant). Where the Rules row finds a most-turns rule inside a skill, or one tool's rule in the prompt, the reference puts each rule at the layer matching how often it applies. The commerce-architecture skill covers both. The loop row is the largest change, so the table lists it last.